# How to Operate the Code Modernization Pane from the Keyboard

The Code Modernization plugin for Claude Code can draw a live progress pane beside the transcript. It is early access and loads only when function hooks are turned on:

```sh
CLAUDE_CODE_ENABLE_FUNCTION_HOOKS=1 claude
```

**Show or hide it.** Type `/modernize-panel open` or `/modernize-panel close`. The command flips the same switch as the **hide** and **show pane** buttons. With `/modernize-panel json` you get a printout of the reading the pane draws from.

**Give it the keyboard.** Buttons can be clicked. To avoid the mouse, press `ctrl+x tab` so the pane takes the keyboard, then use Tab and Enter. On a tall enough terminal the pane prints this hint under its buttons. Hotkeys work in the band above the prompt; these are the rule review deck's digits, typed from an empty prompt.

**Pick a button.**
- **put in prompt** places the step shown under **Next** in the prompt box.
- **sign the brief** appears while the brief is unsigned and opens the sign-off dialog.
- **review rules** opens the rule review deck.
- **stop the run** appears while agents are working and interrupts the turn.
- **hide** / **show pane** closes the pane or brings it back.
- **system 1/2** appears when the workspace holds more than one system and follows the next one.

**Sign by command.** `/modernize-sign [name, role]` signs the brief's approval block.

**Skip looking for a refresh control.** None exists. The pane rereads its files after a command writes, when a turn ends, and every 20 seconds while idle.